The people-report skill, found in the human-resources plugin of Anthropic's knowledge-work-plugins repository, sorts its key metrics into four categories: retention, diversity, engagement and productivity. These categories are a separate list from the skill's four report types, which are headcount, attrition, diversity and org health. Diversity is the only name that appears in both lists.